**A link in the system prompt that the agent can't open**

Picture an agent whose system prompt names a status page to read. On self-hosted Claude Managed Agents 0.18.0 the fetch worked, but 0.20.0 can refuse it, because the origin of a URL now decides whether it's fetched. Passing the link in a user message fixes the refusal. Expect a higher inference bill too, since one additional billed model request accompanies each fetch. Both effects come from changes to the `web_fetch` tool.